The brand-review skill in Anthropic's Marketing plugin gives four pieces of advice on punctuation and emphasis. Exclamation marks get limited use, and never more than one. Ellipses are to be avoided in most professional contexts. ALL CAPS is to be avoided, with bold used for emphasis instead. Emoji use depends on the channel: minimal or none in professional channels, and where appropriate on social channels.